**Will anything start running by itself when I boot a restored server?**

*I expected a freshly restored self-hosted Claude Managed Agents server to sit idle until a client calls it. A colleague says otherwise. Who's right?*

It depends on the release that the backup was taken on. From 0.20.0 onward, a backup can contain work that picks up again the moment a server starts. Two kinds are involved: scheduled deployments, which follow the schedules saved in the backup, and dynamic workflow runs that were open at backup time.

For such a backup, pause the scheduled deployments and end any workflow run that must not continue before you start the server. If the backup came from a release earlier than 0.20.0, you can skip this step entirely.